A Model Context Protocol (MCP) server that doesn't use Dynamic Client Registration for OAuth may still need no manual app registration, because Claude Code automatically discovers one alternative. Manual work comes in when discovery fails: you create an OAuth app in the server's developer portal and supply its credentials while adding the server. The alternative that Claude Code supports and detects is the Client ID Metadata Document, abbreviated CIMD.